A `medium` default effort on the Claude API, in contrast to `high` on Claude Mythos 5, is shared by three models that have the same 1M context and 128K max output. Pricing from $0.10 input / $0.50 output per million tokens, adaptive thinking, and a June 2026 knowledge cutoff describe Claude Haiku 5.5. An October 2026 cutoff with adaptive thinking always on describes the other two: Claude Sonnet 5.6 at $2 / $10 and Claude Opus 5.6 at $4 / $20.